**Q: We have a Priority Tier commitment and run Claude Fable 5 on it today. That just carries over when we move to Claude Fable 5.2, right?**

No. Priority Tier supports Claude Fable 5, but Claude Fable 5.2 isn't supported on it. Changing your model name from `claude-fable-5` to `claude-fable-5-2` moves that traffic to a model that Priority Tier doesn't cover.

An organization holding a Priority Tier commitment has to plan capacity for Claude Fable 5.2 separately. While you do that planning, check your rate limits before shifting production traffic, because Claude Fable 5.2 has its own rate limit, apart from the one that Claude Fable 5.1 and Claude Fable 5 share.